Getting a broken Amazon S3 bucket to accept writes again doesn't guarantee that the missed data comes back. With customer-owned storage in the Enterprise Frontier Safeguards (EFS) beta, Anthropic still has to perform a recovery afterward, with no promise of success. Speed therefore matters: repair the bucket at the earliest chance. Once the write failure has lasted longer than roughly an hour, report it right away, and report again after the repair, both times to your Anthropic account team.